**A handover conversation about three inherited MCP tunnels**

Priya had taken over three Claude Enterprise MCP tunnels and opened each one's page in **Organization settings > Tunnels** with Tomas, who had run them.

"The first has the banner 'This is a beta tunnel'," she said. "Can I bump the chart version in Argo CD?"

"Never edit that install's chart," Tomas said. "With Argo CD, or with `helm template`, nothing prevents chart 3 from replacing it. That tunnel can't be upgraded in place. You build a replacement and keep the old one working meanwhile, which includes checking that certificate renewal runs. The server certificate expires after 90 days."

The second page showed a **Beta token**, and the cluster ran a `3.0.0-alpha` chart. "Talk to the Anthropic account team before you create a token or upgrade," Tomas said. "Alpha releases use different values and image names, so you need the steps from them. The tunnel keeps its ID, domain, and connectors, but warn people that long calls may be cut."

The third also had a **Beta token**, but it had moved from alpha to release 3.0.0. Priya suggested rotating the token during the next upgrade. "Don't," he said. "Rotating it disconnects the tunnel clients using it."

She asked what else might be lingering. Tomas had installed with a Tunnels API key, which Helm stores in its release history Secrets, recoverable from the cluster until revoked. An Owner or Primary Owner had to revoke it through **Manage keys** under **Tunnels API** before any migration work, and after every later use of such a key.